Four account-level tasks in Zoom Team Chat have only an admin scope in the OAuth tables of the Zoom plugin in `anthropics/knowledge-work-plugins`. Listing an account's public channels is mapped to `team_chat:read:list_channels:admin`. Pulling a channel's activity logs is mapped to `team_chat:read:list_channel_activity_logs:admin`. A channel's retention policy needs one granular scope for each direction: reading it takes `team_chat:read:retention:admin`, and changing it takes `team_chat:update:retention:admin`. The suffix `:admin` is part of every one of these names.